To keep long runs from crashing, the author of an eval runner for a grant-proposal summarizer wrapped every Claude API call in a catch-all handler: retry a few times, then record a score of zero and move on. It felt like good engineering.

That handler sets up the expensive failure in eval hill-climbing, the loop of changing an app and re-running a fixed eval. When a round changes a config setting such as a model parameter, a tool config or `effort`, the server validates it at create or call time. A runner that degrades the config error into retries or scored zeros will run the entire set anyway. The cheap outcome is a loud validation error on one case. So the author runs a single probe case first and makes sure a rejected setting surfaces as an error before the full pass starts.